Usage tags (beta) in Claude Desktop on 3P come prefilled on new work: a new chat, session, or scheduled task starts with the values that the user last chose on that computer. Quick Entry applies those same values but doesn't display them. Usage tags are admin-defined labels for tracking cost, and tagging chats, sessions, and scheduled tasks needs Claude Desktop 19.28495.1 or later.